**Picking an option in Claude Code without arrow keys**

Typing a number and pressing Enter is how a menu choice gets made when the Claude Code CLI presents each option as its own numbered line. A prompt with only a yes or no answer takes `y` or `n`, again followed by Enter. This way of answering, which replaces moving a highlight with the arrow keys, belongs to screen reader mode in Claude Code 2.1.181 and newer.